After rolling the database back, a developer at a sheet-music transcription service plans a script that downloads every stored file, one at a time, to see which ones come back empty-handed. The service runs on self-hosted Claude Managed Agents and keeps its scores in the Files API.

A built-in command produces that list:

```bash
cma-server files audit
```

It reports the files whose contents are gone after the restore. For how to run it, follow the documentation in the new release's archive, not the old one that the deployment was rolled back to. When a restore doesn't change releases, "old" and "new" both mean the release in use.

The audit belongs to the checks at the end of a restore, and it applies only when the restored deployment uses the Files API. Deployments that don't use the Files API skip it.